**Listing skills with AWS credentials**

AWS credentials, a region and a workspace ID are what the curl example needs to list skills on Claude Platform on AWS. Authentication uses AWS SigV4 request signing with the string `aws:amz:$AWS_REGION:aws-external-anthropic`, and no bearer token appears. The workspace is named in a header, filled from `ANTHROPIC_AWS_WORKSPACE_ID`. The call goes to List Skills, the beta `GET /v1/skills` endpoint.

```bash
curl https://aws-external-anthropic.$AWS_REGION.api.aws/v1/skills -H 'anthropic-version: 2026-10-21' --aws-sigv4 "aws:amz:$AWS_REGION:aws-external-anthropic" --user "$AWS_ACCESS_KEY_ID:$AWS_SECRET_ACCESS_KEY" -H "x-amz-security-token: $AWS_SESSION_TOKEN" -H "anthropic-workspace-id: $ANTHROPIC_AWS_WORKSPACE_ID"
```